The Base44 connector is an integration listed in the claude.com marketplace under the tagline "Build and manage Base44 apps". Its listing says that users can create, edit and manage Base44 apps directly from Claude. Base44, in the words of the same listing, is an AI-powered app builder. The marketplace page carries an "Add to Claude" link for the connector.